"Where is my order?" is the message that the owner of an online tea store answers most often. He would like a planned sequence of WhatsApp messages instead: news about the order, a path for help when something goes wrong, and a note after the parcel arrives. Writing all of that out from a blank page has stalled him for weeks.

The skill `whatsapp-commerce-journeys` drafts such sequences. It belongs to WhatsApp Business Skills, a plugin from Automations.app in the Claude marketplace. Automations.app's description says that the skill drafts WhatsApp Business ecommerce workflows for order updates, support and post-purchase follow-up, which are the three stages the owner has in mind. The listing calls these workflows "consent-aware", meaning that the drafts take customer consent into account. He adds the plugin to Claude from its marketplace page to get the skill.